**`RUNNING` in the Claude Java and PHP SDKs**

`RUNNING` is the status value that marks a tool call as async in both the Java and PHP SDKs for the Claude Messages API: the `tool_result` is sent right away, and the final result for that call comes later. Java reaches it as `ToolResultBlockParam.Status.RUNNING` and sets it on `ToolResultBlockParam.builder()`. PHP reaches it through `Anthropic\Messages\ToolResultBlockParam\Status` and passes it as a named argument to `ToolResultBlockParam::with(...)`. The same block must not include `is_error`.

```java
.status(ToolResultBlockParam.Status.RUNNING)
```

```php
status: Status::RUNNING
```